Plenty of Python utilities accept only a built-in dictionary, while `client.messages.create(...)` in the Anthropic Python SDK hands back a message object built as a Pydantic model. Copying the fields over by hand is unnecessary, because the Claude API message can convert itself into a plain dict. The method that does this is `message.to_dict()`.

```python
message = client.messages.create(...)
record = message.to_dict()
print(record)
```